A library system's Java service lets each branch configure which details to capture from patrons' purchase suggestions. Because the fields vary, the developer can't describe the result with one Java class, and she needs to assemble the shape in code.

Structured outputs make the Claude API's response follow a JSON schema, and that schema can be sent as raw JSON. The Claude Java SDK builds one with `JsonOutputFormat.Schema.builder()`. Each schema key is added through `.putAdditionalProperty(key, JsonValue.from(value))`:

```java
import com.anthropic.core.JsonValue;
import com.anthropic.models.messages.JsonOutputFormat;

Map<String, Object> properties = new LinkedHashMap<>();
properties.put("book_title", Map.of("type", "string"));
properties.put("wants_audiobook", Map.of("type", "boolean"));

JsonOutputFormat.Schema schema = JsonOutputFormat.Schema.builder()
    .putAdditionalProperty("type", JsonValue.from("object"))
    .putAdditionalProperty("properties", JsonValue.from(properties))
    .putAdditionalProperty("required", JsonValue.from(
        List.of("book_title", "wants_audiobook")))
    .putAdditionalProperty("additionalProperties", JsonValue.from(false))
    .build();
```

The method name resembles the schema keyword `additionalProperties`, but the method adds every key here, including `type`. The keyword itself should be `false` on every object in the schema.